`mcp-proxy` is the proxy in the Claude Enterprise MCP tunnel stack, the containers that run in an organization's network. Its job is to match the hostname of each request to a route. The stack has one route to each Model Context Protocol (MCP) server. You pick the route's name, such as `docs`, and the route points to that server's internal URL, which can use either HTTP or HTTPS.